Three days after an Anthropic reviewer turned down his recipe-scaling plugin, Tomás has pushed two corrections to GitHub, and nothing in the developer portal has changed.

His submission to Anthropic's directory was rejected, and the directory stops scanning a rejected submission, so pushes alone go unnoticed. To restart it, he opens the plugin from **Submissions** at claude.ai/directory/manage and follows these steps:

1. Read any changes the reviewer asked for under **Requested changes** on the **Review** tab.
2. Update the plugin and push the fix.
3. Select **Resubmit for review** on the **Review** tab.

Resubmitting runs every check again. The button appears only on rejected submissions. Someone who disputes a rejection has to appeal before editing or resubmitting the plugin, because either action ends the chance to appeal it.